The Workspaces page of the Claude Console (`platform.claude.com/settings/workspaces`) has an **ID** column showing each workspace's ID, the `wrkspc_` value used in the `anthropic-workspace-id` header of Claude API requests. The default workspace is listed there too. List Workspaces, an Admin API endpoint, is a second place to get IDs, though it leaves the default workspace out unless you pass `include_default=true`.